# Questions and answers: web content in Claude Desktop v4.16336.0

**Why was I signed out of claude.ai in the built-in browser?**
Claude Desktop's built-in browser can import cookies for some sites from another browser. Version 4.16336.0, released on 2026-11-03, took claude.ai off that list of sites. People who had imported claude.ai earlier were signed out of it in the built-in browser at the next launch.

**Can I import the claude.ai cookies again?**
No. From that version, claude.ai is not among the sites available for cookie import.

**Can Claude in the desktop app start a shortcut that I saved in the Claude in Chrome extension?**
Not since that release. It removed the tools that Claude used to list those saved shortcuts and to start them.

**A button in my HTML preview in Cowork should open a print dialog. Why does nothing appear?**
The release removed print, alert and confirm dialogs from Cowork's HTML and SVG file previews. The removal covers dialogs triggered by buttons that you click in the page, so a click does not bring them back.

**Can a previewed page still download a file?**
Yes, with a timing condition: the page can start a download only shortly after you click in it.

**What happens when a preview hangs?**
Two earlier behaviors ended with the update. A hung preview used to be able to stay on screen under the name of the next file, and it could keep running after it was closed. Neither happens from v4.16336.0.